**How the LaTeX to PDF plugin works**

The LaTeX to PDF plugin, according to its Claude marketplace listing, has two starting points. Claude can write the LaTeX itself, or it can take the user's existing work from a link, in the form of a .tex file (a LaTeX source file) or a zipped project. From there the listing gives one sequence of steps. Claude compiles the LaTeX, checks the first page and the warnings, and then gives the user the PDF.